Setting a default once and replacing it for a single Claude API call needs no second client in Go. For instance, `anthropic.NewClient(option.WithHeader("X-Some-Header", "custom_header_info"))` puts that header on all requests, while adding `option.WithHeader("X-Some-Header", "some_other_custom_header_info")` to one `client.Messages.New()` call overrides the value for that call. Both positions accept the same kind of value, a closure that mutates a `RequestConfig`. The Anthropic Go SDK calls this type `RequestOption`, and functions in its `option` package return it, following the functional options pattern.